Should an agent be given everything that might matter? Marta, who leads a small team building a customer support agent with Anthropic's API, has so far said yes. Every manual, past ticket and lookup result stays in the conversation just in case.

Anthropic's engineering blog on effective context engineering for AI agents argues for a different approach. It frames context as a resource problem: context is finite and has diminishing marginal returns, so each added token tends to contribute less. The core discipline is finding the smallest set of high-signal tokens that maximize the likelihood of the desired outcome.

For Marta, this means deciding what the agent needs in view right now and moving the rest out. Tool-result clearing drops old lookups that can be fetched again, compaction condenses a long conversation into a summary, and memory stores notes outside the active context.